A kept thinking block, meaning a block of Claude's reasoning from an earlier turn that stays in the context, counts as input on later Claude API requests. Its size for billing is the length of the full thinking, even when the developer saw only a summary. Models differ in whether they keep such blocks. A block that the Claude API strips or drops from the context costs nothing on that request.